**Max events per request on self-hosted Claude Managed Agents 0.20.0? Getting a 400 on a batch of 80.**

The cap is 50 events in a single request. Anything bigger is rejected with a `400` error, which explains your failure. Break the batch into pieces that each fit, for example one request with 50 events and a second with the remaining 30.

This is one of the requests that can succeed on 0.18.0 and fail on 0.20.0, so a client written against the older release may have no splitting logic at all. If you have other clients that send events in bulk, update them to batch in groups of 50 or fewer.